The `mnt` line is in `/etc/synthetic.conf`, yet `/mnt` still isn't there. A developer connected remotely to a vineyard's office Mac, which will host a harvest-logging agent with saved notes, would rather not restart a machine he can't reach in person.

He doesn't need to. In the macOS setup for memory stores in Claude Managed Agents (beta) self-hosted sandboxes, `apfs.util` with `-t` creates the link from that line without a restart:

```bash
sudo /System/Library/Filesystems/apfs.fs/Contents/Resources/apfs.util -t
```

Then he checks the result:

```bash
ls -ld /mnt /mnt/memory
```

Two things should be true before he starts the worker, the process that downloads the stores. The first line ends with `/mnt -> System/Volumes/Data/mnt`, and the second lists the worker's user as the owner of `/mnt/memory`.